**`notifications/events/error` (MCP Events extension)**

`notifications/events/error` reports a recoverable failure on a push stream in the Model Context Protocol Events extension (SEP-3415, created 2026-10-05). A single failed upstream fetch is a typical cause. The `events/stream` subscription stays active, and the server retries and resumes. The notification does not end the subscription; only `notifications/events/terminated` does that.

```json
{"jsonrpc":"2.0","method":"notifications/events/error","params":{"error":{"code":-32603,"message":"UpstreamError","data":{"reason":"Gmail API 503"}},"_meta":{"io.modelcontextprotocol/subscriptionId":1}}}
```